**Silent workflow failures caused by missing labels**

A silent failure of the GitHub workflows can come from a missing label. The fix is a `gh api` call per label, for example:

```bash
gh api repos/OWNER/REPO/labels -f name="agent-building" -f color="FBCA04"
```

The same command shape creates `agent-complete` with color `0E8A16` and `tests-failed` with color `D93F0B`. CLAUDE.md in `riv2025-long-horizon-coding-agent-demo`, which Anthropic built for the AWS re:Invent 2025 demo and no longer maintains, lists this problem among its common issues under the heading "Labels missing".